**Q: In our last cloud integration we kept an endpoint URL in a config constant. What's the equivalent for the Anthropic-operated Claude API that bills through Google Cloud Marketplace?**

You don't keep a URL constant. That product is Claude Models on Google Cloud (Anthropic managed), and its SDK clients, which are in beta, build the endpoint themselves. You supply three values: the Google Cloud project ID, the workspace ID and the location. The location defaults to `global` and should stay there, so most setups only set the first two.

```bash
export ANTHROPIC_GOOGLE_CLOUD_PROJECT="my-project"
export ANTHROPIC_GOOGLE_CLOUD_WORKSPACE_ID="wrkspc_..."
# ANTHROPIC_GOOGLE_CLOUD_LOCATION defaults to global
```

With those in place, `AnthropicGoogleCloud()` in Python or `new AnthropicGoogleCloud()` in TypeScript assembles the address. Never write the endpoint by hand in SDK code.